**Personal habits that follow you between projects**

Every time Sofia, a graduate student, opens another course repository, she tells Claude again that she likes short functions and wants tests run before a commit. She tried symlinking a notes file into each project, but the linked rules wouldn't load until she approved external imports there.

User-level rules in Claude Code fit this need. They are personal markdown files in `~/.claude/rules/`, and they apply to every project on the machine:

```text
~/.claude/rules/
├── preferences.md
└── workflows.md
```

Sofia puts her coding tastes in `preferences.md` and her commit routine in `workflows.md`. The approval step disappears as well. A symlink in a project's `.claude/rules/` whose target lies outside the working directory is handled like an external import and waits for approval, whereas shared rules stored in `~/.claude/rules/` load without it.